Marco maintains an internal operations bot that queries databases, calls outside APIs and edits files. Since he added a few more abilities last month, tasks that used to work have started failing. He wonders whether to divide the bot into smaller ones. Anthropic's January 23, 2026 article "Building multi-agent systems: When and how to use them" lists three signals that tool set specialization, meaning separate agents with focused toolsets, would help.

The first is quantity: an agent with too many tools, often 20+, struggles to select the right one. The second is domain confusion, where tools span unrelated domains such as database operations, API calls and file system operations, and the agent mixes up which domain applies. The third is degraded performance, where adding tools makes existing tasks worse, suggesting the agent has reached its capacity for tool management. Marco's bot matches the third signal, and its tools span the domains named in the second.